A pull request at a crane-hire firm is titled "AWS access for the nightly fleet agent." It edits one policy document, and the reviewer suspects that is too few.

Scheduled deployments, a beta Managed Agents feature, need permissions in three places on Claude Platform on AWS, where each run creates its session as an IAM role:

- **The role's trust policy** allows the `aws-external-anthropic.amazonaws.com` service principal to call `sts:AssumeRole` and `sts:SetSourceIdentity`.
- **The role's own permissions** allow `aws-external-anthropic:CreateSession`, `sts:GetWebIdentityToken` and `sts:TagGetWebIdentityToken`.
- **The caller**, meaning the IAM principal that sets the role on the agent through `execution_identity`, needs `iam:PassRole` on that role.

The last item is not covered by any managed policy, since none grants `iam:PassRole`, so the team has to grant it separately. The role must also be in the same AWS account.